**Can I use "API / Terraform read-only mode" to block API writes?**

*We want to pause our Claude Tag automation during a migration and let admins edit by hand. That toggle looks like it makes the API read-only. Right tool?*

It does the opposite of what you're after. Despite the label **API / Terraform read-only mode**, this setting (Claude Tag read-only mode) limits people making manual changes. It places no limit on the Claude Tag API or on Terraform.

Turn it on during your migration and claude.ai and Slack would refuse most of your admins' hand edits, even an organization owner's, while every endpoint of the Claude Tag API (beta, Claude Enterprise organizations only) would go on responding exactly as before. For admins to edit freely, the mode should stay off.